A support engineer at a tutoring company notices that calls to Zoom work all morning in short tests but start failing once a session has run for about an hour. The timing matches the life of an access token, the credential sent with each API call. The authentication-flows guide in the Zoom plugin, part of Anthropic's knowledge-work-plugins repository, gives a token lifetime of 1 hour for all four supported OAuth flows. For Authorization Code, Authorization Code + PKCE and Device Code, it also lists a refresh lifetime of 15 years. It lists no refresh lifetime for Server-to-Server OAuth, and its examples for that flow request a new access token when the old one nears expiry. The engineer should find out which flow the app uses, then either refresh the expired token or request a new one.